Every time a lecture starts, the university's captioning service connects to Zoom and is dropped moments later. Hana, the engineer on call, notices that Zoom's start notification arrives twice.

The RTMS lifecycle guide in the Zoom plugin for Claude marks this case as critical. RTMS is Zoom's flow for streaming live media to a server. When the RTMS started webhook arrives, the server must respond with HTTP 200 immediately, before any processing. If the reply is delayed, Zoom retries the webhook, and the retry creates a second connection that kicks out the first one. Hana's handler did its setup work before replying, so she moves the response to the first line, as the plugin's example does:

```javascript
const RTMS_EVENTS = ['meeting.rtms_started', 'webinar.rtms_started', 'session.rtms_started'];

app.post('/webhook', (req, res) => {
  res.status(200).send();  // FIRST!

  const { event, payload } = req.body;
  if (RTMS_EVENTS.includes(event)) {
    handleRTMSStarted(payload);
  }
});
```